**People keep mentioning "few-shot" when I talk about my Claude ticket router. What does that mean, and what would it get me?**

Few-shot prompting means putting a few worked examples in the prompt. For ticket classification, each example pairs a sample request with the summary and intent (category label) that you expect back. The examples show Claude how the output should be formatted, which improves accuracy and consistency.

One example might read:

```
Example 2 Input:
<request>The jacket I bought is too small. Can I swap it for a large?</request>

Example 2 Output:
<summary>The user wants to exchange a jacket for a larger size.</summary>
<intent>Refund/Exchange</intent>
```

Anthropic's example routing prompt uses this input-and-output pattern, with samples that include a customer's thank-you note and a complaint about website popups.